**Curious about the mechanics: after I send `input_examples` with a tool, what happens to them, and what does Claude learn from them?**

The Claude API puts them into the prompt alongside your tool's schema, so Claude sees them as concrete patterns for well-formed tool calls. `input_examples` is the optional array of sample inputs on a tool definition, and those samples indicate three things: when to include optional parameters, what formats to use, and how to structure complex inputs.

Take a `get_weather` tool with a required `location` and an optional `unit`. The pair `{"location": "Tokyo, Japan", "unit": "celsius"}` and `{"location": "New York, NY"}` shows how locations are written and that `unit` can be omitted. The examples add input tokens, and each must be valid against the tool's `input_schema`.